Ask the primary owner first: in a Claude Enterprise organization, that person turns on the Analytics API and creates the credential for spend reports by project tag, the label set on a claude.ai project. Borrowing a parent organization's key isn't an option for these beta Usage and Cost Analytics API reports. In the documented Python example, the credential is stored in the `ANTHROPIC_API_KEY` environment variable. What you need there is an Analytics API key with the `read:analytics` scope.